The OpenAI-compatible endpoint of the Claude API lets developers test Claude models inside existing OpenAI integrations. Only three things need to change: the API key, the base URL and the model name. Launched on February 27, 2025, this compatibility layer supports core chat completions functionality.